**`CLAUDE_CODE_STOP_HOOK_BLOCK_CAP`**

`CLAUDE_CODE_STOP_HOOK_BLOCK_CAP` raises the limit on how many times in a row a `Stop` hook can keep Claude from ending its turn in Claude Code. A `Stop` hook is a check that runs when Claude tries to finish and blocks the stop by exiting with code 2. Without a raised cap, once the hook has blocked eight stops in a row with no tool call between them, Claude Code overrides the next block and ends the turn.